**Decision guide: should the current-against-proposed comparison run?**

Step 4b of the portfolio-rebalance-review skill, in Anthropic's Claude for Financial Advisors plugin, compares how the household's current portfolio and the proposed one would have performed. Step 2b is the earlier analytics step, which reads a saved portfolio, Step 4 drafts the rebalance plan, and Step 6 produces the output. The skill has Claude settle these questions in turn.

**Did Step 2b run?** If not, Claude neither offers nor runs the comparison. The exception is an advisor who has since agreed to the save, in which case Step 2b runs first.

**Did the advisor ask for analysis only?** Then the comparison is neither offered nor run.

**Did Step 4 produce changes worth comparing?** A household that is in band across every sleeve has no proposed book, so there is nothing to offer.

**Did the advisor accept the offer?** The close of Step 6 offers the comparison, and Step 4b runs only on acceptance, in the same session. A declined offer isn't repeated. The skill's reason for waiting is that a draft plan saved under the client's name before the advisor has weighed it reads as the recommended path.

**Is separate permission to save needed?** No. The Step 6 offer says that the comparison saves a portfolio, so accepting it is the agreement. Claude saves a household named `"{Household Name} — Rebalance Review {YYYY-MM-DD} (Proposed)"`, because the platform's performance comparison reads saved portfolios. The book uses Step 4's post-trade weights and keeps the advisor's earlier proxy and exclusion decisions.

Whatever the answer on the comparison, the allocation Before / After is still written. It is Step 4's own arithmetic and needs no saved book.